**Q: Why do some agents get trusted with more responsibility while others never move past simple tasks?**

Anthropic's article "Building AI agents for startups", dated November 3, 2025, attributes the difference to three capabilities: modular design, agent decisions that are visible and traceable, and humans kept in the loop where judgment is required. In the article's argument, these separate agents that get more responsibility from agents that stay stuck handling simple tasks. It adds that building such capabilities takes time and experience. That is the reason it gives for why starting small matters so much: early, modest deployments are where a startup's team gains the experience.